**The writing-skills module of Superpowers**

The writing-skills module belongs to Superpowers, a skills library plugin for Claude Code. It teaches users how to author new skills and how to test them. The method, according to the plugin's Claude marketplace listing, is to take the principles of test-driven development (TDD) and apply them to documentation.